High concern is the level assigned to five indicators in the enterprise risk tier assessment for Agent Skills, each for its own reason:

- Code execution: scripts run with full environment access.
- Instruction manipulation: it can bypass security controls.
- MCP server references (`ServerName:tool_name`): they extend access beyond the Skill itself.
- Network access patterns: they are a potential data exfiltration vector.
- Hardcoded credentials: secrets are exposed in Git history and the context window.

Each Skill is evaluated against these before deployment is approved.